A team working through AWS or Google Cloud does not have to go through `api.anthropic.com` to rename a Managed Agents session. The same beta operation is reachable at `aws-external-anthropic.$AWS_REGION.api.aws` on Claude Platform on AWS and at `claude.googleapis.com` on Google Cloud (Anthropic managed). Moving a request between platforms means adjusting three things: the base URL, the credentials, and the place where the workspace is named. The operation behind all three hosts is Update Session, `POST /v1/sessions/{session_id}`, called with the header `anthropic-beta: managed-agents-2026-04-01`.